**Q: So the cold-start interview records our preferred positions, and vendor-ai-review tests our actual contracts against them. Do I have that split right?**

You do. The vendor-ai-review skill in anthropics/claude-for-legal states its purpose as that contrast: "The cold-start interview captures what you *want*. This skill checks what you *agreed to*", and it flags the gaps between those two things. The cold-start interview is the ai-governance-legal plugin's first-run setup, in which the plugin asks about matters such as which regulations apply and what your use case red lines are, then reads your seed documents. In the skill's words, vendor AI terms are "where your governance positions actually get tested", so the review sets the contract language against the positions the team recorded.